`vscode://anthropic.claude-code/open` is a URI handler that Claude Code 2.1.72 added for VS Code. It opens a new Claude Code tab programmatically. The handler accepts two query parameters, `prompt` and `session`, and both of them are optional.

```
vscode://anthropic.claude-code/open
```

Claude Code is Anthropic's agentic coding tool, usable in the terminal or an IDE.